An agent that tidies the codebase of a podcast hosting service seems to stall partway through a job. The Go program behind it prints whatever arrives from the run but never sends a reply.

If the agent was created in Claude Managed Agents (beta) with the `auto` permission policy (Go SDK 1.72.0+), a paused tool call is one explanation. Under `auto`, a call can stop and wait for approval. The policy appears in the agent toolset's default config like this:

```go
PermissionPolicy: anthropic.BetaManagedAgentsAgentToolsetDefaultConfigParamsPermissionPolicyUnion{
    OfAuto: &anthropic.BetaManagedAgentsAutoPolicyParam{},
},
```

The answer is the application's job. Its event loop, the code that reads the session's stream of events, responds to the paused call with `allow` or `deny`. The podcast team should extend that loop to answer such pauses: a person who is watching can decide, and an unwatched run gets `deny`.